**I was preparing ahead and put `egress.allowed_hostnames` in our config without turning anything on. Now our self-hosted Claude Managed Agents server won't start. Why?**

The other `egress.*` settings are valid only alongside `egress.gateway_enabled: true`. If any of them is set while the gateway isn't enabled, the server doesn't start, and `egress.gateway_enabled` (`CMA_EGRESS__GATEWAY_ENABLED`) defaults to `false`.

You have two ways out. Remove the egress settings until you're ready for them, or enable the gateway. Enabling it makes the server work with the egress gateway, through which sandboxes reach public hosts, and makes it accept vault credentials of type `environment_variable`. If you take that route, also supply the three required settings: `egress.gateway_key_file`, `egress.ca_cert_file`, and `egress.gateway_proxy_address`.